While debugging a grocery-substitution assistant, an engineer pointed the shell at a request-logging proxy by exporting `ANTHROPIC_BASE_URL`. In that same shell he now intends to add workspace members with Terraform, signed in as an organization admin.

There is a risk here. When `ANTHROPIC_BASE_URL` names a proxy or gateway, the Anthropic Terraform provider (`anthropics/anthropic`, in beta) can send the admin token there. On the Claude API, organization resources such as `anthropic_workspace_member` need an organization-level credential, for example an `ant auth login` with the `org:admin` scope, and that is the token at stake.

The remedy is to start each Terraform command that uses this credential with `env -u ANTHROPIC_BASE_URL`, which removes the variable for that one command:

```bash
env -u ANTHROPIC_BASE_URL terraform plan
env -u ANTHROPIC_BASE_URL terraform apply
```